**Why do two Claude models log the same tool argument differently?**

*Odd thing in my logs: one Claude model's tool call and another's carry what should be the same file path, yet the JSON text isn't character-for-character equal. Is one of them broken?*

Probably neither. Claude model versions differ in how they escape Unicode characters and forward slashes in the JSON they produce for tool inputs (the arguments of a tool call). The text can differ while the value stays the same, as this Python check shows:

```python
import json

a = '{"path": "docs/menu.txt"}'
b = '{"path": "docs\\/menu.txt"}'

print(a == b)                          # False
print(json.loads(a) == json.loads(b))  # True
```

Compare parsed values on the Claude API: `json.loads()` in Python, `JSON.parse()` in JavaScript. Never match against the serialized string.